A cloud administrator runs Claude Code through Microsoft Foundry. He adds a specific model version to the permitted list, and developers report that it still isn't in the menu when they go to switch models.

Listing a model in `availableModels`, the allowlist in managed or policy settings, permits it, but whether it gets a row in the `/model` picker depends on the provider. On Amazon Bedrock, Google Cloud's Agent Platform and Microsoft Foundry, Claude Code adds a row for a listed model ID only when the ID starts with `anthropic.`. Mantle model IDs carry that prefix. For any other listed version that has no built-in row, he also needs to add it to a `modelPicker` lineup, which accepts IDs in the provider's own format. The ID then sits in both `availableModels` and the lineup.